**I have a pile of cURL snippets written for api.anthropic.com. What has to change so they work against Claude Models on Google Cloud (Anthropic managed)?**

Make three edits to each snippet.

1. **Swap the base URL.** Replace `https://api.anthropic.com` with the project-scoped URL, which for the Messages API and other workspace routes is:

```text
https://claude.googleapis.com/v1/projects/{project}/locations/global/workspaces/{workspace}/invoke
```

2. **Change how you authenticate.** Send a Google access token in an `Authorization: Bearer` header, and delete the `x-api-key` header.
3. **Move the workspace into the URL.** The workspace ID fills the `{workspace}` segment, so don't send an `anthropic-workspace-id` header.

Keep the Claude API path, such as `/v1/messages`, and append it after `invoke`. The body and the `anthropic-version` header carry over as they are, though Messages and Token Counting requests face a lower size limit on this offering.